**Replica count changed outside Helm**

When the most recent change to the number of replicas came from something besides Helm, a Helm command for self-hosted Claude Managed Agents on Kubernetes can report a conflict on `.spec.replicas`. Check which fields the report lists. Provided that no other field appears alongside that one, the fix is to repeat the identical command with `--force-conflicts`.